`[verify]` is the middle citation tier in the aia-generation skill, which runs AI impact assessments in the ai-governance-legal plugin of Anthropic's claude-for-legal repository. It applies to citations from model knowledge that are real but should be checked. The skill lists specific delegated or implementing acts, regulator guidance, NYC DCWP rules, Colorado AI Act provisions, harmonized standards, effective dates, EEOC guidance, and anything post-2023.